Shortening, rewriting or improving an Etsy description without losing any size, material, care, licence or delivery detail is the job of one skill in SEO Optimize Listing for Etsy, a Claude marketplace plugin. The aim of the rewrite is text that both buyers and Etsy search understand, and the skill that does it is improve-description.